Proving who is calling takes one header line when a request to the Claude API is built by hand in cURL or a plain HTTP client. The developer's API key is passed as that header's value, separate from the JSON body that holds the model and messages. With the key stored in the shell variable `ANTHROPIC_API_KEY`, the line references the variable. The header's name is `x-api-key`:

```bash
-H "x-api-key: $ANTHROPIC_API_KEY"
```